**Q: We force a tool on some turns with `tool_choice` and raise `max_tokens` on others. Will that trip Claude's preserved-thinking check?**

Neither will. The preserved-thinking check, which ties each thinking block to the conversation that produced it, looks at `system`, `tools` and earlier messages. Four things fall outside it: `cache_control` markers, `effort`, `max_tokens` and `tool_choice`. Note the difference between `tool_choice`, which is unchecked, and the `tools` list, which is checked.

Being outside this check doesn't make a setting free to change. A top-level `effort` change passes the check yet should still be treated as starting the prompt cache over.

Which Claude models are checked, and what a failed check does, both change with releases. Read the current Preserved thinking documentation instead of hard-coding assumptions.